**Q: Go developer here. Our self-hosted Claude Managed Agents set `InferenceGeo`, and we plan to move off the Claude API. Does the pin carry over?**

It doesn't. Pinning the region where inference runs works only with the `anthropic` provider. The field is `inference_geo`, spelled `InferenceGeo` in Go and C# and `inferenceGeo` in Java and PHP. With any other provider, your server refuses requests that set it.

Agents that already exist are the subtle part. They keep running after the switch and still display their region, yet the server ignores that region and gives no warning. Before you leave `anthropic`, confirm that the new provider runs in the region your agents pin.